A cloud architect preparing a talk on deployment patterns wants a real example of what customers gain when each one gets a separate environment. Anthropic's case study on Panther, a security monitoring platform that uses Claude in Amazon Bedrock, describes such a single-tenant deployment model and lists its benefits. Each Panther customer gets complete data isolation within its own Amazon Web Services (AWS) environment. It gets direct integration with its existing AWS security tools and services, and granular control over data handling for compliance requirements. It also gets secure proxy access to Claude's capabilities without exposing sensitive data. The architect can cite these four points as the case study's account of how Panther delivers Claude inside a customer's own environment.